A child agent scope in @Claude's configuration, such as an overlay bound to one Slack channel beneath a workspace agent scope or the org-level agent, cannot be used to remove a skill, plugin or instruction that a parent provides. The `config-guide` skill of Anthropic's claude-tag-troubleshoot plugin gives the reason: skills and plugins are inherited by union, custom instructions by concatenation, and both operations only add.